Something missing or refused in the Claude Console while you enable Enterprise Frontier Safeguards (EFS, beta) on Claude Platform on AWS calls for different responses. A card marked **Ineligible** carries a tooltip on its badge with the cause and the next step. A refused bucket means you should pause before connecting another. An absent **Safety Case and Transcript storage** setting means you should pause before saving. In both of those cases, and when the **Enterprise Frontier Safeguards** card is hidden entirely, contact your Anthropic account team.